**Who gave the Code with Claude talk about running an AI-native engineering org, and what did it cover?**

Fiona Fung, Director of Engineering for Claude Code, gave that session at Code with Claude, and it was recorded. Her subject was how to run an AI-native engineering organization, and she used Anthropic itself as the case. She walked through what broke at Anthropic, with three areas named in the session description: review, ownership and hiring. The session also covered the norms that Anthropic had to rewrite in order to keep shipping. The backdrop for all of this is the point at which agentic coding goes from a tool that individuals use to the default across an organization.